**Bedrock base URL for the Mantle provider**

**Bedrock base URL** is an optional connection field for the Bedrock Mantle provider in Claude Desktop on 3P (Claude Desktop configured for third-party inference). When set, it replaces the default `bedrock-mantle.<region>.api.aws/anthropic` endpoint. The value must be the full SDK base URL, including the `/anthropic` path:

```
https://bedrock-mantle.us-east-1.api.aws/anthropic
```

A host name without that path is not the full SDK base URL that the field expects.